When a Telegram bot's username is easy to guess, answering every stranger with a pairing code can attract spam. The Telegram plugin for Claude Code can avoid that by dropping unknown senders' DMs without any reply, using `/telegram:access policy allowlist`. Sending a code and dropping the message is the default behavior, named `pairing`. Shutting out all traffic, even from allowlisted users and groups, is the `disabled` value. All three are values of the config key `dmPolicy`, which governs DMs from people outside the allowlist.